A librarian designing a workshop on working with Claude wants a structure with a research basis, not her own loose list of tips. The 4D Framework for AI Fluency fits. AI Fluency is the ability to collaborate effectively with AI tools, and the framework identifies four core competencies that, when combined, help people make the most of their AI interactions:

1. Delegation
2. Description
3. Discernment
4. Diligence

For her credits slide, she notes that the framework was developed through a research collaboration between Professor Rick Dakan of Ringling College of Art and Design and Professor Joseph Feller of University College Cork. She gives each of the four competencies its own part of the workshop.